An analyst building a dashboard is about to write a JSON-decoding step after her image extraction, assuming that Claude's answer will arrive as a string she must convert herself.

That step is unnecessary with LlamaIndex's `MultiModalLLMCompletionProgram`, as the Claude Cookbook's Python multi-modal notebook of March 8, 2024 showed. The program was built with a Pydantic class, `TickerList`, as its `output_cls` and an `AnthropicMultiModal` instance as its LLM, and calling it returned a parsed Pydantic object instead of JSON text:

```python
llm_program = MultiModalLLMCompletionProgram.from_defaults(
    output_cls=TickerList,
    image_documents=image_documents,
    prompt_template_str=prompt_template_str,
    multi_modal_llm=AnthropicMultiModal(max_tokens=300),
    verbose=True,
)
response = llm_program()
print(response)
```

The print statement displayed:

```
fund='ARKK' tickers=[TickerInfo(direction='Buy', ticker='TSLA', company='TESLA INC', shares_traded=93664, percent_of_total_etf=0.2453)]
```

`TickerList` holds a `fund` string and a list of `TickerInfo` entries, and the output shows the nested trade already converted into a `TickerInfo` object.